**Q: How do I limit Claude Code Action reviews to PRs from certain people?**

Trigger on `pull_request` with `types: [opened, synchronize]`, then add a job-level `if:` condition that compares `github.event.pull_request.user.login` to each chosen username, joining the comparisons with `||`.

```yaml
on:
  pull_request:
    types: [opened, synchronize]

jobs:
  review-by-author:
    if: |
      github.event.pull_request.user.login == 'developer1' ||
      github.event.pull_request.user.login == 'external-contributor'
    steps:
      - uses: anthropics/claude-code-action@v1
        with:
          prompt: |
            Please provide a thorough review of this pull request.
            Pay extra attention to coding standards, security practices,
            and test coverage since this is from an external contributor.
          anthropic_api_key: ${{ secrets.ANTHROPIC_API_KEY }}
```

The Claude Code Action documentation recommends this pattern for PRs from new team members, external contributors, or specific developers who need extra guidance, and it points to `examples/pr-review-filtered-authors.yml`. Pull requests from forks are skipped unless `allow_fork_prs` is `true`, which matters when a listed author works from a fork.